**I've got a small single-page web demo with no backend. Can I create the Anthropic TypeScript SDK client right in the page and call Claude from there?**

Not with the default settings. The Anthropic TypeScript SDK (`@anthropic-ai/sdk`) has web browser use disabled by default, and the reason is to avoid exposing your API credentials, such as the key that authenticates your Claude API calls. The restriction is a default that applies to web browsers specifically. Node.js 20 LTS or later (non-EOL versions), Deno v1.28.0 or higher, Bun 1.0 or later, Cloudflare Workers and Vercel Edge Runtime are all supported runtimes, so the Claude calls for your demo can run in one of those.